# A log line that points at `messages.1.content.0`

Your logs for a `claude-fable-5-2` conversation show status 400, a path into the `messages` array, and advice to delete something:

```text
messages.1.content.0: Invalid `signature` in `thinking` block. The block is bound to a different conversation. Remove the block, or set `thinking.block_binding.prefix_mismatch_behavior` to "drop_block".
```

The path marks the rejected thinking block. Stripping out that one block won't resolve the problem, whatever the wording implies. What you're seeing is a failure of the Claude API's prefix check, the preserved-thinking test of whether the content before a thinking block is still what it was. To follow the `"drop_block"` suggestion, also send the beta header `thinking-binding-controls-2026-08-01`.